Memory stores (beta) in Claude Managed Agents (beta) are encrypted with the customer's key under customer-managed encryption keys (CMEK) on Claude Platform, together with their memories and memory versions. Other Managed Agents data shares this coverage: agent configurations, environments, webhooks, sessions and their events, and dreams (research preview). Vault credential values are the exception and stay under Anthropic's key.